`.claude-plugin/marketplace.json` is the file that makes a Git repository a plugin marketplace. It lists your plugins and the location of each one. Organization sync on claude.ai, which distributes an organization's own plugins from a GitHub or GitLab repository to **Plugins & skills** or **Plugins** in **Organization settings**, expects the repository you sync to be a plugin marketplace, so the repository must have this file.